Every matching agent is fetched by default when the public beta Anthropic Terraform provider reads its `anthropic_beta_bedrock_agents` data source. To put a ceiling on how many come back, a configuration supplies a number. Zero is treated the same as supplying nothing, meaning no ceiling. The argument that holds this number is `max_items`. Both of these blocks fetch all items:

```hcl
data "anthropic_beta_bedrock_agents" "unset" {}

data "anthropic_beta_bedrock_agents" "zero" {
  max_items = 0
}
```